A crossword publisher runs its agent on its own machines. One script adds new clues to a word bank while another prunes duplicates from it, and the editor finds the file garbled.

With async tools in Claude Managed Agents (beta, header `managed-agents-2026-04-01`), the agent starts scripts that make tool calls, and those calls can run at the same time even when they change the same files. In a self-hosted sandbox, several `bash` calls can be open together, and the worker determines which shell runs each one. Touching the same file doesn't put two calls in a queue.

The opposite assumption fails too: the API doesn't guarantee that any two calls overlap, so a design that needs both running at once is unsafe. The publisher can have each script write its own file, then merge the two after both calls have returned.